**Permissions for `/etc/claude-desktop/org-plugins/` on Linux**

`/etc/claude-desktop/org-plugins/` is the organization plugins directory for Claude Desktop on 3P on Linux (version 18.35363.0 or later). `root` should own it, everything in it, and the `/etc/claude-desktop` folder above it. Group and others get read access but no write access: mode `755` for folders and for the programs and scripts that a plugin runs, and mode `644` for other files. This terminal command creates the folders:

```bash
sudo install -d -m 755 /etc/claude-desktop /etc/claude-desktop/org-plugins
```